The head of a small marketing team is unsure which parts of a campaign her staff should do and which an AI helper should take. Anthropic's article on how Slack builds human-agent teams describes the core rhythm of such a team as a cycle of handoffs. Agents powered by Claude in Slack handle the production work: drafting, summarizing, monitoring and preparing. They pass the results to a person. That person reviews, decides and redirects, then hands the work back so agents can carry out the next step. Applied to the campaign, an agent prepares a draft, a marketer reviews it and chooses a direction, and the work returns to the agent for the next step. The article notes that humans review and make decisions at the end of each loop.